### Letting an agent trigger code that lives in your application

Some work, such as looking up an order in your own database, has to run in your program instead of inside the agent's session. Claude Managed Agents covers this with a request-and-reply exchange. The agent asks by emitting an event that carries a tool name and its input; your Python client checks that the call is permitted, runs the matching function, and reports what it returned. The request is `agent.custom_tool_use`, the reply is `user.custom_tool_result`, and the mechanism is called a custom tool.

```python
if event.type == "agent.custom_tool_use" and event.evaluated_permission == "allow":
    text = call_tool(event.name, event.input)  # your function; send text back as the result
```